**Why a Claude Code skill used an unlisted tool, or had a listed command blocked**

Two behaviors can surprise the author of a Claude Code skill. Claude may call a tool that the skill never listed, because unlisted tools remain available under the user's permission settings. And a Bash or PowerShell command that the skill did list may be stopped, because the auto mode classifier is able to block it. Both are documented limits of `allowed-tools`, the `SKILL.md` frontmatter field that removes approval prompts for the tools it names.